# Migration plan: from Console clicks to a Python pipeline for WIF

Our Workload Identity Federation (WIF) setup on Claude Platform is maintained by hand in the Claude Console. This plan moves it into the infrastructure repository using the Admin API, which manages service accounts, federation issuers and federation rules under `/v1/organizations`. With the configuration in code, CI can provision it and we can reproduce it in another organization.

**Phase 1: decide who acts.** An admin's interactive login yields an `org:admin` token that acts as a user. The pipeline will hold a federated token, which acts as a service account and cannot perform every operation, so some tasks may remain with a person.

**Phase 2: create one rule by hand.** An admin opens `platform.claude.com/keys/workload-identity`, selects **Connect workload**, and sets the OAuth scope to `org:admin` under **Advanced rule options**. The rule matches one exact identity, our GitHub Actions workflow on a protected branch. The wizard creates a service account with the Admin organization role or asks for an existing admin account. That single rule lets the workflow manage issuers and all workspace-scoped rules.

**Phase 3: point the Python SDK at the rule.**

```bash
export ANTHROPIC_FEDERATION_RULE_ID=fdrl_...
export ANTHROPIC_ORGANIZATION_ID=00000000-0000-0000-0000-000000000000
export ANTHROPIC_SERVICE_ACCOUNT_ID=svac_...
export ANTHROPIC_IDENTITY_TOKEN_FILE=/path/to/jwt
unset ANTHROPIC_API_KEY ANTHROPIC_AUTH_TOKEN
```

```python
import anthropic

client = anthropic.Anthropic()

service_accounts = client.organization.service_accounts.list()
```

The `svac_...` ID is the rule's target service account, and `ANTHROPIC_IDENTITY_TOKEN` can stand in for the file variable. A leftover API key or auth token would take precedence over federation, which is why both are unset. We add `ANTHROPIC_WORKSPACE_ID` only if the rule becomes enabled for all workspaces or more than one.